The owner of a staffing agency handles every arrival and departure on the agency's Claude Team plan herself. Her office manager, who has the User role, keeps a list of names and forwards it each Monday, so new hires wait days for access. The Admin role fits this job. On Claude Team and Enterprise plans, Admins, Owners and the Primary Owner can invite new members, remove members and cancel invitations, and Users cannot. As an Owner or Primary Owner, the agency head can modify the office manager's role to Admin. He can then send invitations, withdraw one sent by mistake and remove departing staff, without gaining billing access. He still cannot invite or remove Admins or Owners, and only the Primary Owner can provision new seats.